All at once, rather than piece by piece, is how a summary reaches a streaming client that used the Claude API's on-demand compaction beta (header `compact-2026-09-04`). There are no `content_block_delta` events to accumulate. The client should tolerate `ping` events before the block opens or before it closes with `content_block_stop`, and should read the finished `compaction` block from the single `content_block_start` event.